**Q: New to Claude Code. I got a prompt saying "This shell -c script runs rm and could not be checked". Should I just hit approve?**

Read the script first. That message concerns an inline script, meaning one passed with `-c` to `sh`, `bash`, `zsh`, or a similar POSIX shell. The script runs `rm`, and Claude Code couldn't check it.

When you see `This shell -c script runs rm and could not be checked`, the command counts as a critical-path removal. That is the category Claude Code uses for `rm` and `rmdir` commands targeting protected directories such as the filesystem root, your home directory, or your working directory. Go through the script to see what it deletes, and approve it only after that.